Local MCP servers are Model Context Protocol servers that run on the user's own machine, and Claude Desktop can be connected to them for direct system access. They differ from remote MCP servers, which are hosted on the internet and are available from any MCP client with an internet connection. A local server has to be installed and configured on each device where it is used.